The logging code in a veterinary-clinic scheduling chat first checks whether a per-step token breakdown exists in each response, on the guess that it appears only when the conversation was condensed.

With the compaction beta `compact-2026-01-12` enabled on the Claude Messages API, that check is unnecessary. Threshold compaction summarizes older context at a token threshold, and once its beta is on, every response carries `usage.iterations`, whether or not anything was compacted. The array holds one entry for each sampling iteration. An entry gives a `type`, for example `"compaction"` or `"message"`, along with `input_tokens` and `output_tokens`:

```json
{
  "type": "message",
  "input_tokens": 23000,
  "output_tokens": 1000
}
```

The logger can loop over the array on every response and store one row per entry. To learn whether a new summary was written, it should look at each entry's `type`, since the array's presence says nothing about that.